Windsor.ai Ads and Marketing Data is a Claude marketplace plugin whose functions include reporting on advertising performance. Its listing says it reports on campaigns, keywords, search terms, quality score, impression share and ROAS, which stands for return on ad spend. The plugin gets its data through Windsor.ai from sources such as Google Ads, Meta Ads (Facebook Ads) and Microsoft Ads.